A floor layout confined to the task that created it forces each new thread to begin from nothing, an outcome the plant schematic is meant to avoid. When saving the plant setup page fails, the user therefore has to be told: Claude is instructed to say the layout will last for this task only, and the layout is kept in that task's `profile_path`, where the plant profile is read from. This fallback belongs to floor-view setup in the daily-production-report skill of Anthropic's Claude for Manufacturing plugin.